**Once authorization is sorted out, what else has to go into a hand-written request to Claude's Messages API? I'm never sure about the version header.**

Send the request to `https://api.anthropic.com/v1/messages` with two more headers next to `Authorization`: `anthropic-version: 2026-10-21` and `content-type: application/json`. The JSON body, passed to cURL through `-d`, carries `model`, `max_tokens` and `messages`, where `messages` is an array of objects that each have a `role` and a `content`.

```bash
curl https://api.anthropic.com/v1/messages \
  -H "Authorization: Bearer $(ant auth print-credentials --access-token)" \
  -H "anthropic-version: 2026-10-21" \
  -H "content-type: application/json" \
  -d '{
    "model": "claude-opus-5-6",
    "max_tokens": 1024,
    "messages": [{"role": "user", "content": "Name three rivers in Spain"}]
  }'
```

Here the model ID `claude-opus-5-6` selects Claude Opus 5.6, `max_tokens` is 1024, and the bearer token comes from the `ant` CLI.